# Arrival, Deletion and Editing in Zoom Meeting SDK Chat: A Comparison

The Windows C++ chat example in the partner-built Zoom plugin for Claude, kept in the anthropics/knowledge-work-plugins repository, handles three events that concern an individual message. Each has its own callback in `IMeetingChatCtrlEvent`, the Zoom Meeting SDK's chat listener interface, and the callbacks differ in what they hand to the app.

| | Arrival | Deletion | Edit |
|---|---|---|---|
| Callback | `onChatMsgNotification` | `onChatMsgDeleteNotification` | `onChatMessageEditNotification` |
| Arguments | `IChatMsgInfo* chatMsg, const zchar_t* content` | `const zchar_t* msgID, SDKChatMessageDeleteType deleteBy` | `IChatMsgInfo* chatMsg` |
| Type the example switches on | `SDKChatMessageType` | `SDKChatMessageDeleteType` | None |

Arrival and editing both deliver an `IChatMsgInfo`, the message object. It identifies the sender through `GetSenderUserId()`, which returns an unsigned int, and `GetSenderDisplayName()`. Its text comes from `GetContent()`, and its `SDKChatMessageType` comes from `GetChatMessageType()`. Deletion delivers a message ID and a delete type instead.

The two types answer different questions. `SDKChatMessageType` tells who a message went to: everyone (`SDKChatMessageType_To_All`), one person privately (`SDKChatMessageType_To_Individual`) or the waiting room (`SDKChatMessageType_To_WaitingRoomUsers`). `SDKChatMessageDeleteType` tells how a message was removed. The example handles deletion by the sender (`SDKChatMessageDeleteType_By_Self`), by the host (`SDKChatMessageDeleteType_By_Host`) and by DLP policy (`SDKChatMessageDeleteType_By_DLP`).

Two further callbacks carry no message at all. `onChatStatusChangedNotification(ChatStatus* status)` is called when chat privileges change. `onShareMeetingChatStatusChanged(bool isStart)` is called when meeting chat sharing starts or stops, and the example logs "started" when `isStart` is true and "stopped" otherwise.